Pulling the audit records of human access by Anthropic staff takes a GET request with two headers and a type filter. The headers are `anthropic-version: 2026-10-21` and `x-api-key`, which carries the Compliance Access Key. A parameter like `limit=50` can be added. Results arrive in the usual Compliance API Activity Feed envelope (`has_more`, `first_id`, `last_id`), page the same way as other activities, and accept the date filters `created_at.gte` and `created_at.lt`. The URL is `https://api.anthropic.com/v1/compliance/activities`, and the filter that selects Access Transparency events is:

```bash
--data-urlencode "activity_types[]=anthropic_access"
```